Suppose an agent built on claude-opus-5-6 chains many tool calls before a person replies, and each task has a known cost or latency ceiling. Its developer would like the model to manage its own token spend over the long run and, near the limit, to report progress or summarize what it found instead of stopping partway through an action. That combination of needs is what the Claude API's task budgets feature, currently in beta, is meant for.